Effort on Claude Fable 5.2 (`claude-fable-5-2`) is a parameter that controls thinking depth, latency and cost. Its default on the Claude API is `high` for this model. Since adaptive thinking, the mode in which the model decides how much to think, is always on for Claude Fable 5.2, effort is how a developer steers it. Anthropic's advice is to choose a level for each workload.